An inbox rule flags anything from Anthropic, and the developer of a catering company's internal menu-costing assistant treats it as her only alert for a pending decision. Her company applied for Enterprise Frontier Safeguards (EFS, in beta) through Claude Models on Google Cloud (Anthropic managed).

Anthropic does email the decision, but on that platform and on Claude Platform on AWS the message might not reach her. She should also check the Verification Portal, Anthropic's site for applying to programs. On both platforms she signs in to it only from the Claude Console, with **Open Verification Portal** on the Grants or Programs page.

Review can take several weeks, and the time has a use. The caterer plans to accept the EFS terms, so it should start preparing for the program requirements now, since meeting them can take time.